# Decision guide: which fix does a Claude Code voice dictation problem need?

Voice dictation in Claude Code transcribes speech into the prompt. It works in the CLI, where `/voice` enables it, and in the VS Code extension, which has a microphone button. Both need a claude.ai account. Match your symptom to one of these cases.

**Is your terminal missing from the macOS Microphone list?** When the app isn't shown under System Settings → Privacy & Security → Microphone, that screen offers nothing to enable. Reset the terminal's microphone permission state with `tccutil reset Microphone <bundle-id>`, using the terminal's own identifier, then quit it with Cmd+Q and relaunch. The following `/voice` run brings up a new macOS permission prompt.

**Do words appear, but as nonsense or in a language you weren't speaking?** Check the language setting. Dictation assumes English unless you choose another language in `/config`, and you should make that choice before you dictate.

**Did the VS Code extension report `Dictation error: The microphone stopped sending audio`?** Retry by clicking the microphone button. The text recognized so far is still in the prompt box and has not been submitted.

**Did the VS Code extension show `Dictation stopped: no speech recognized for 15 seconds` or `Dictation stopped at its 2-minute limit`?** Those were the messages before v2.1.332. Their later counterparts are `Dictation stopped: no speech recognized for 60 seconds` and `Dictation stopped at its 10-minute limit`. Those longer limits hold for a visible panel, so keep the panel visible while you dictate.